A fitness coaching app shows a "learn about this model" link in its footer. When the app moved from Claude Sonnet 5 to Claude Sonnet 5.5, the developer edited the old address by hand, changing `5` to `5-5`, and a reviewer flagged that the result differs from the address Anthropic lists.

Each of the two models has its own system card, Anthropic's detailed documentation of that model, and the addresses differ in more than the version number. The Claude Sonnet 5 System Card is at https://www.anthropic.com/claude-sonnet-5-system-card. The Claude Sonnet 5.5 System Card is at https://www.anthropic.com/document/claude-sonnet-5-5-system-card, with a `/document/` segment before the name. The footer should use the second address in full now that the app runs on Claude Sonnet 5.5, and the first belongs only where Claude Sonnet 5 is discussed.